Short chats from an apartment-repair intake bot reach the monitoring tool, but traces of long ones never appear. The building company's gateway, which sits in front of that tool, logs them as rejected for size because it was configured with an unusually small cap.

Lowering the content limit in Claude's OpenTelemetry tracing is the fix. With Full content mode, which includes prompts and responses, each span (one step of a trace) holds up to 0.75 MB of content by default. That stays below the 1 MB request limit of many observability platforms and proxies, but a stricter platform or proxy calls for a smaller value.

Set `traces.max_content_bytes` in the Anthropic SDK (spelled differently in some languages) or **Maximum content size in MB** on the Console destination. Content over the limit is then shortened, and the span gets `anthropic.content.truncated` set to `true`.